**What "No seat assigned" means on a Claude Team plan**

"No seat assigned" is the status of a Claude Team plan member who holds neither a Standard nor a Premium seat. Such members remain part of the organization, but they can't use Claude until someone reassigns them a seat. They also do not count toward the organization's seat limit.